**Adaptive thinking on the Claude Messages API: what's the syntax?**

Add a top-level `thinking` object to the body of your `POST /v1/messages` request and set its `type` to `"adaptive"`. The beta API reference example for Create a Message does this with the model `claude-opus-5-5`:

```json
{
  "max_tokens": 1024,
  "messages": [{"content": "Hello, world", "role": "user"}],
  "model": "claude-opus-5-5",
  "thinking": {"type": "adaptive"}
}
```

In that example `type` is the only key inside `thinking`. The field sits at the same level as `max_tokens`, `messages` and `model`, and the full example uses it together with `system` and `tools` in one request. The Amazon Bedrock version of the example keeps the same `thinking` value and names the model `anthropic.claude-opus-5-5`.